Connection IDs in Claude Platform OAuth (beta) start with `ocon_`. The connection that such an ID names is the record of a link to your app. It can be a customer's connection, tying the customer's Claude organization to one of your user profiles, or a sign-in connection, tying a person's Claude account to your app. The revocation endpoint accepts a connection ID in its `connection_id` parameter.